**`CCR_AUTO_MODE_*` variables and the self-hosted runner**

`CCR_AUTO_MODE_ALLOW`, `CCR_AUTO_MODE_ENVIRONMENT` and `CCR_AUTO_MODE_SOFT_DENY` are three variables that Claude Code's self-hosted runner used to hand on to its sessions. Claude Code 2.1.295 (October 8, 2026) changed the runner so that it stopped passing all three into a session's environment. A session started by the updated runner does not receive them from it.